**`.jsonl` capture files for preserved thinking**

A `.jsonl` capture file stores one conversation sent to the Claude API, with one request body per line. The files are used to diagnose preserved thinking, the check on models such as Claude Fable 5.2 that invalidates `thinking` blocks after an edited turn. Ten to thirty conversations are enough. The same files serve as the test slice that is replayed against the API to obtain its own diagnosis, and the diff script reads them as well:

```text
python3 shared/preserved-thinking-migration/prefix_diff.py captures/conversation-0001.jsonl
```